**Q: Which diagrams does the k12-lesson-differentiation skill pick for algebra, linear functions and geometry?**

Each of those has an assigned primary visual model in the math reference of Anthropic's k12-lesson-differentiation skill, one of the skills included with Claude for Teachers. For proportional relationships and linear functions, the model is a table of values or a coordinate graph. For algebraic structure and equation reasoning, it is an equation balance model or a variable representation. For geometric relationships, it is a labeled diagram with annotated parts. These pairings come from the "Concept → primary visual model" table under rule R4 on below-level scaffolds, where a visual organizer is acceptable when it is matched to the concept being taught.